Dynamic workflows, in the Claude Managed Agents beta, are programs that the agent writes to run many agents in the background and combine their results. They are the approach to choose for most work that needs more than one agent. That includes work with many pieces, parallel work, and a long task that should complete sooner. Audits, migrations, deep research, and cross-checking are typical examples.